When to include optional parameters, what formats to use, and how to structure complex inputs: these three aspects of a well-formed tool call can be demonstrated to Claude with concrete samples. A scheduling tool, for instance, could present one sample with an optional field filled in, one without it, and one with a nested attendee object. In the Claude API the samples belong in the `input_examples` array of the tool definition, and they are included in the prompt alongside the tool schema.